An operations engineer runs a deployment helper built on the Claude Agent SDK. He set the deny rule `Edit(//secrets/**)` so nothing under `/secrets` would be overwritten, then found a file there changed. The log showed that Claude had run a setup script, and the script had written the file.

The rule did its job, but its reach is limited. A deny rule of `Edit(//secrets/**)` makes Claude Code block Claude's own file tools, such as `Edit`, `Write`, and `NotebookEdit`, from writing under the absolute path `/secrets`. It doesn't follow a script that Claude launches and that opens files by itself, so such a script can still write there.

To close that gap for sandboxed commands, he needs two further steps: turn on Bash sandboxing, and add the path to the `denyWrite` setting. The `Edit` rule covers the file tools, and `denyWrite` covers sandboxed commands.